An electronics datasheet assistant logs prompt size per team from one usage field, and after an optimization the log shows almost nothing, even for a brand-new session with long component documents attached.

The optimization was prompt caching on the Claude Messages API, and the field was `input_tokens`. In a cached request, `input_tokens` reports the tokens after the final cache breakpoint, meaning the last `cache_control` marker. The assistant uses four breakpoints with `claude-opus-5-6`: tools, instructions, RAG documents (the retrieved datasheets) and the final user message. Since the last marker sits on the final user message, almost nothing follows it, and `input_tokens` is near 0 on first and subsequent requests alike.

The remaining prompt tokens appear in `cache_creation_input_tokens` (written to the cache) and `cache_read_input_tokens` (read from it). In the Python SDK, this prints all three:

```python
print(response.usage.model_dump_json())
```